**Q: For my own tools I write a description and a JSON schema. What do I have to write to hand Claude the web search tool in a streamed request?**

Much less. Anthropic's Python example for streaming a Messages API request with web search on Claude Opus 5.6 defines the tool with three fields:

```python
tools=[{"type": "web_search_20250305", "name": "web_search", "max_uses": 5}]
```

The `type` is `web_search_20250305`, the `name` is `web_search`, and `max_uses` is set to 5. Take care not to swap the first two: the string with the numeric suffix is the type, and the short string is the name. A custom tool such as `get_weather` is declared with `name`, `description` and `input_schema`, but this web search definition carries neither a description nor a schema. Pass the list as the `tools` argument of `client.messages.stream(...)`.